**Detecting Real-Time Media Streams failures and status changes (Zoom Video SDK, Windows)**

When Real-Time Media Streams (RTMS) fails in a Windows app built on the Zoom Video SDK, the app's `IZoomVideoSDKDelegate` class is given a failure reason through `onRealTimeMediaStreamsFail`. Changes in RTMS status have their own method: the SDK passes a status value to `onRealTimeMediaStreamsStatus`. These two methods make up the RTMS group of the delegate.

```cpp
void onRealTimeMediaStreamsFail(RealTimeMediaStreamsFailReason failReason) override {}
void onRealTimeMediaStreamsStatus(RealTimeMediaStreamsStatus status) override {}
```